**List of assignable workspace roles on Claude Platform?**

*Writing our onboarding doc. What can I pick when adding an organization user or developer to a workspace? I've seen five role names.*

Four of the five can be assigned by hand. An organization user or developer can be given any of these in a workspace:

- Workspace Admin
- Workspace Developer
- Workspace Limited Developer
- Workspace User

The fifth name is Workspace Billing, which cannot be manually assigned. A person inherits it by holding the organization `billing` role. If your team runs on Claude Models on Google Cloud (Anthropic managed) or Claude Platform on AWS, note in the doc that workspace roles work differently on those platforms.